**Q: What steps is Claude told to carry out in the Claude Security plugin's Early Reachability Audit?**

The Early Reachability Audit, stage 2 of the plugin's attack-surface-analysis skill, assigns four jobs. First, Claude is to recover the authentication boundary and the protocol state machine from the code. Second, it is to compare the message ordering the code implements against the ordering that is required. Third, every reachability claim has to be proven with a recorded trace. Finally, Claude is to produce a ranked audit inventory that separates intended early reachability, meaning paths the developer deliberately left reachable early, from unintended early reachability, meaning paths that are reachable early by accident.